An agent's own ARN can be read from the agent list in the public beta Anthropic Terraform provider, and it should not be mistaken for an IAM role's ARN. It stays fixed for good, but not every agent has one: where an agent was created without it, the value comes back null. In the `items` of the `anthropic_beta_bedrock_agents` data source, this ARN is the attribute `resource_arn`.

```
resource_arn (String)
```